### `HTTPS_PROXY` and `ANTHROPIC_BASE_URL` for Claude Code connection errors

`HTTPS_PROXY` and `ANTHROPIC_BASE_URL` are the two environment variables to consider when Claude Code can't connect to the API, and each addresses a different setup. `HTTPS_PROXY` is for working behind a corporate proxy, and it has to be set before you launch Claude Code. `ANTHROPIC_BASE_URL` is for routing through an LLM gateway or relay: set it to that gateway's or relay's address, and Claude Code sends model requests there instead of `api.anthropic.com`.